# Questions about long conversations and data retention on the Claude Messages API

In these answers, ZDR means zero data retention, covering both Legacy ZDR and the beta Enterprise Frontier Safeguards arrangement (EFS ZDR).

**Does a very large prompt change eligibility?**
No. The 1M token context window on `/v1/messages` is eligible for ZDR and for HIPAA readiness, just like standard Messages API calls. Fine-grained tool streaming qualifies for both as well.

**Can old tool use and thinking be cleared from the context?**
Context editing, configured through `context_management`, clears tool use and thinking, and it applies those edits in real time. It is ZDR eligible. It is not HIPAA eligible.

**What about tools that are still working?**
Async tools, meaning requests with the wait tool or with tool results marked `status: "running"`, are ZDR eligible but not HIPAA eligible. Used without a message thread, they store nothing extra.

**What changes on a message thread?**
A request that carries `thread` is eligible for neither arrangement. The thread's conversation, system prompt and tools are kept in memory under a server-managed encryption key, are never written to durable storage, and are deleted within 1 hour of the thread's last use. That retention governs the entire conversation, so async calls that are still running on the thread fall under it too. Your use of other ZDR-eligible features is unaffected.

**Will a ZDR organization's thread requests go through?**
Some will not. Under both Legacy ZDR and EFS ZDR, the API blocks some requests that include `thread` and answers with a `400` `thread_unsupported_request` error. Omit `thread` and send the complete conversation in the request instead.